Work that is easier to check is, in Anthropic's view, both a practical benefit and a safety benefit. Anthropic credits this quality to the way Claude Opus 5.5 writes, leading with the most important information, using less jargon than earlier models, and keeping to the writing rules a user supplies. A longer task comes with a plain statement of what was done, what was found, and what is needed from the user. Anthropic also describes Opus 5.5 as precise in following instructions and as staying within scope.